The Apollo plugin for Claude Code and Cowork configures the Apollo MCP Server automatically at installation. Its README calls this "one-click integration". There is no server to set up by hand and no config file to edit. The user installs the plugin and then authenticates with an Apollo account, which connects the plugin to Apollo.io.